Greeting-card verses are the product of a small print-on-demand site, and each order triggers several drafts from Claude. The developer labels drafts with timestamps to match them to API calls, but parallel drafts often share the same second and the labels collide.

The site calls Claude Models on Google Cloud (Anthropic managed), the Claude API that Anthropic runs and that is reached through a Google Cloud project. Successful responses from this offering carry the `request-id` header, which identifies the request that produced the response. The developer can read that header from the HTTP response and save its value in the same database row as the draft.

One condition shapes the code: the header is promised for successful responses. The error-handling path should therefore treat `request-id` as optional and keep working when it is absent.